**I assumed adding a plugin marketplace from the Claude Code command line only downloads some files. Do I have to put it in my settings by hand afterwards?**

No. Running `claude plugin marketplace add` does both jobs. Claude Code writes the marketplace to disk, and it also adds the marketplace to `extraKnownMarketplaces`, the settings key that declares which marketplaces should exist. The entry goes into your user settings, so look there if you want to confirm that the command worked. On disk, Claude Code tracks fetched marketplaces in `known_marketplaces.json` under `~/.claude/plugins/`. Declaring a marketplace is separate from turning on its plugins, which is controlled by the `enabledPlugins` key.